Behind an LLM gateway, Claude Code may start every session, not only the first, without freshly fetched feature flags, the values from Anthropic that enable flag-gated features. The reason is that it has no credential for making the fetch. Three conditions together produce this: requests go to a host that isn't Anthropic's, no API key is in use, and a gateway token handles authentication. In environment variable terms, `ANTHROPIC_BASE_URL` names the non-Anthropic host and `ANTHROPIC_AUTH_TOKEN` holds the token.